**Why custom `user.*` keys are ignored on Claude apps gateway sessions**

Setting `user.*` or `identity.*` keys through `OTEL_RESOURCE_ATTRIBUTES` has no effect on a Claude Code session that signed in to a Claude apps gateway with `/login`, because the gateway identity is applied last. The OpenTelemetry export uses the authenticated values. Group membership from the identity provider (IdP) arrives as a comma-separated string in `user.groups`, the signed-in email in `user.email`, and the IdP subject in `user.id`. The marker for exports stamped this way is `identity.source`, with the value `gateway-oidc`.